# Worked example: finding and editing Claude Desktop's MCP configuration on Windows

Dana uses Claude Desktop on Windows under the computer username `dana`. She wants it to start the Filesystem Server, a local Model Context Protocol (MCP) server, with access to her Desktop and Downloads folders.

She looks first in the settings within the Claude window, which is the wrong place. The MCP configuration is reached from the Claude menu in the system's menu bar, through "Settings...". That opens the Claude Desktop configuration window, which is separate from the Claude account settings. She clicks "Developer" in the left sidebar and then the "Edit Config" button. Because she has never configured a server, the button creates a new file. Had one existed, it would have opened that one.

The file is `claude_desktop_config.json`, and on her system it lives at `%APPDATA%\Claude\claude_desktop_config.json`. A Mac would keep it at `~/Library/Application Support/Claude/claude_desktop_config.json`, and a Linux machine at `~/.config/Claude/claude_desktop_config.json`. On all three, it tells Claude Desktop which servers to start automatically at launch and how to connect to them.

Dana writes her two folders in the Windows style, doubling each backslash:

```json
{
  "mcpServers": {
    "filesystem": {
      "command": "npx",
      "args": [
        "-y",
        "@modelcontextprotocol/server-filesystem@2.4.1",
        "C:\\Users\\dana\\Desktop",
        "C:\\Users\\dana\\Downloads"
      ]
    }
  }
}
```

She chose folders that she is comfortable having Claude read and modify, as the server operates with her account's permissions. After saving, she quits Claude Desktop completely and starts it again.